How long does a cloud session's transcript stay around? A developer at a travel booking site asks because the team builds postmortems from such transcripts, and one disappeared after its owner tidied up.

In Claude Platform's Compliance API, remote session transcripts (sessions in the cloud) other than Claude Tag have no default retention period. Users control them by default. For sessions that Claude starts from a chat, the organization's retention policy applies as well. After content is deleted, the Compliance API cannot return it.

A team that has to keep chat content or remote session transcripts past deletion, a legal hold being one such case, should archive at ingestion time. That means exporting chat, file, artifact and remote session content to its own storage as the pipeline reads it. The remote session endpoints serve Claude Enterprise data only.